Choosing the 1-hour cache write over the 5-minute one adds $6 per million tokens on `claude-fable-5-2`, since the first is priced at $16 and the second at $10. Reading cached tokens costs $0.20 per million, which equals 2.5% of the $8 base input rate. The three figures make up prompt caching pricing for Claude Fable 5.2 specifically; the cache read percentage differs across Claude models.